`block-dangerous-rm` is an example rule that ships with the hookify plugin in the GitHub repository anthropics/claude-plugins-official. Hookify lets users create hooks from lightweight markdown configuration files instead of editing `hooks.json`. This particular rule is defined in the file `plugins/hookify/examples/dangerous-rm.local.md`, and its job is to block dangerous `rm -rf` shell commands.